# How to manage an environment and its work items with the Anthropic TypeScript SDK

Environments are a beta resource under `client.beta.environments`, and their work items (type `BetaSelfHostedWork`) sit under `client.beta.environments.work`. Below, `params` represents each method's parameter object.

**1. Create or find the environment.** `create({ ...params })` posts to /v1/environments and returns a `BetaEnvironment`. To browse existing ones, `list({ ...params })` sends GET /v1/environments and returns `BetaEnvironmentsPageCursor`.

**2. Read or change it.** `retrieve(environmentID, { ...params })` is a GET on /v1/environments/{environment_id}, and `update(environmentID, { ...params })` is a POST on the same path. Either one hands back a `BetaEnvironment`.

**3. Poll for work.** Pass the environment ID, and expect that the result may be null.

```ts
const work = await client.beta.environments.work.poll(environmentID, { ...params });
if (work === null) {
  return;
}
```

The request is GET /v1/environments/{environment_id}/work/poll, and the declared type is `BetaSelfHostedWork | null`.

**4. Act on a single item.** Switch to the work ID as the first argument. `retrieve` reads /v1/environments/{environment_id}/work/{work_id} with GET and `update` posts to it. `ack` posts to that path plus `/ack`, and `stop` posts to it plus `/stop`. Each is called as `(workID, { ...params })` and returns `BetaSelfHostedWork`.

**5. Retire the environment.** `archive(environmentID, { ...params })` posts to /v1/environments/{environment_id}/archive and returns a `BetaEnvironment`. `delete(environmentID, { ...params })` sends DELETE /v1/environments/{environment_id} and returns `BetaEnvironmentDeleteResponse` instead.